The session viewer lives in the Claude Console and serves people running Claude Managed Agents. The feature pairs that viewer with per-session usage totals. Between them they show what an agent did and what it used. Note that the usage totals are per session, so they describe the consumption of an individual session.